A plant with no documents to hand can still complete setup of the Claude for Manufacturing plugin: saying so closes the request for files, and each remaining question is put to the user directly. Documents that turn up afterwards can be added too, which triggers another pass limited to the newly supplied files. The `onboarding` skill describes its Step 2, bulk document intake, as "Skippable, and re-runnable" for these reasons.